**Q: Does the schema for Claude's structured outputs get nested inside `messages`, or somewhere else in the body? And do I send just the schema, or is there a wrapper?**

It lives outside `messages`, and there is a small wrapper. In a Messages API request, `output_config` is a top-level field, a sibling of `model`, `max_tokens` and `messages`. Inside it, `format` is an object with two keys: `"type"`, set to `"json_schema"`, and `"schema"`, which holds the JSON schema that Claude's response will follow.

```json
{
  "model": "claude-opus-5-6",
  "max_tokens": 1024,
  "messages": [{"role": "user", "content": "Extract the sender: Ana Ruiz wrote in today."}],
  "output_config": {
    "format": {
      "type": "json_schema",
      "schema": {
        "type": "object",
        "properties": {"name": {"type": "string"}},
        "required": ["name"],
        "additionalProperties": false
      }
    }
  }
}
```